A print shop's order assistant lost its link to the paper-stock service during a brief outage. The service is healthy again, and the developer wonders whether he must build a reconnect loop or throw away the customer's conversation. In Claude Managed Agents (beta), the platform retries a failed Model Context Protocol (MCP) server connection itself. The retry is tied to the session's state: it happens the next time the session goes from `session.status_idle` to `session.status_running`.

The existing session can therefore stay open. The failure was reported as a `session.error` event containing the server's `mcp_server_name` and a `retry_status`, and the customer can keep interacting in the meantime without the stock tools. When the session next moves from idle to running, the connection to the paper-stock server is attempted again.